A chemistry homework checker sets its reasoning mode by hand, and the request that demands help from a stronger model comes back as a 400 error. The developer still wants those consultations to happen.

On the Claude Messages API, the beta advisor tool (header `advisor-tool-2026-03-01`) lets an executor model consult a stronger advisor model. Forcing that call through `tool_choice` is rejected with manual extended thinking (`thinking: {type: "enabled"}`) and with executors that reject forced tool use. The alternative is to prompt for the call.

Opus executors should follow Anthropic's dedicated prompting guidance for increasing advisor calls on Opus. Other executors use the mid-conversation nudge, a short reminder sent as an extra user message when no advisor call has happened yet. In Anthropic's testing the nudge raised Claude Haiku 4.5 pass rates by roughly 7 percentage points.

Prompting guarantees nothing, so the developer should measure how often the executor really calls the advisor.